`high` ranks above `medium` among the Claude API's effort levels, which set how many tokens Claude spends on a response, yet a single run may not show that order. In Anthropic's three-run example on Claude Opus 5.5, thinking at `high` spanned 19–116 tokens while `medium` spanned 77–97. One `high` run therefore thought less than every `medium` run. Token use varies between runs, so levels should be compared across many prompts by their averages.